**Q: Our team is a mix of Windows laptops and Macs, and one of the Macs is quite old. Which versions of Outlook can run Claude?**

Claude for Outlook runs on three kinds of Outlook client:

- Outlook on the web.
- Outlook on Windows, in both new Outlook and classic Outlook, with a Microsoft 365 subscription.
- Outlook on Mac with a Microsoft 365 subscription, on macOS 13.3 or later.

Check the macOS version on the older Mac. If it is earlier than 13.3, that person should use Claude for Outlook through Outlook on the web in a current browser instead of the desktop app. In every case the mailbox must be on Exchange Online through Microsoft 365.